`closed` is the last state of a Safety Case, the investigation request that Anthropic sends your team in Enterprise Frontier Safeguards (beta). Nothing moves the case back to `open`. A response file, your team's JSON report of its findings, has no effect if you write it to `review-responses/` after the close, because Anthropic ignores it. Any correction to an invalid file therefore has to be made while the Safety Case is still open.